# How to initialize and authenticate the Zoom Windows Meeting SDK in C++

These steps follow the example in "Authentication Flow Pattern", a JWT (JSON Web Token) authentication guide in the meeting-sdk skill of the Zoom plugin. That plugin, found at `partner-built/zoom-plugin` in Anthropic's knowledge-work-plugins GitHub repository, helps Claude plan, build and debug Zoom integrations.

**1. Add the headers and namespace.** The example's includes cover `windows.h`, `zoom_sdk.h` and `auth_service_interface.h`.

```cpp
#include <windows.h>
#include <zoom_sdk.h>
#include <auth_service_interface.h>

using namespace ZOOM_SDK_NAMESPACE;
IAuthService* g_authService = nullptr;
```

**2. Initialize the SDK.** Fill an `InitParam`, pass it to `InitSDK`, and stop if the result is not `SDKERR_SUCCESS`.

```cpp
InitParam initParam;
initParam.strWebDomain = L"https://zoom.us";
initParam.strSupportUrl = L"https://zoom.us";
initParam.emLanguageID = LANGUAGE_English;
initParam.enableLogByDefault = true;
initParam.enableGenerateDump = true;
SDKError err = InitSDK(initParam);
```

**3. Create the auth service and send the token.** `MyAuthListener` is the app's own class derived from `IAuthServiceEvent`, and `jwt_token` is a `std::wstring`. The example confirms that the token is not empty before building the `AuthContext`, and it compares `err` with `SDKERR_SUCCESS` after each call below.

```cpp
err = CreateAuthService(&g_authService);
err = g_authService->SetEvent(new MyAuthListener());

AuthContext authContext;
authContext.jwt_token = jwt_token.c_str();
err = g_authService->SDKAuth(authContext);
```

The app then processes Windows messages until the listener receives the authentication result.

**4. Clean up in order.** When the program finishes, it destroys the auth service first and shuts down the SDK second.

```cpp
if (g_authService) {
    DestroyAuthService(g_authService);
}
CleanUPSDK();
```